**Vault (Claude Managed Agents)**

A vault in Claude Managed Agents is a per-user container of credentials. You register it once for an end user and then reference it by ID on every session you create for that user. Because each user has a separate vault, one person's GitHub, Linear or Slack tokens stay isolated from everyone else's. Vaults answer the question of where to put the tokens.